Section 11, "Patents," of the GNU General Public License v3.0 defines a contributor as a copyright holder who authorizes use under the License of the Program or of a work on which it is based; the work so licensed is the "contributor version." Each contributor grants a non-exclusive, worldwide, royalty-free patent license under its "essential patent claims" to make, use, sell, offer for sale, import and otherwise run, modify and propagate that version's contents. Claims that would be infringed only as a consequence of further modification of the contributor version are excluded. The anthropics/skills THIRD_PARTY_NOTICES.md reproduces this for FFmpeg 7.0.2.